`Artifacts need a claude.ai login` is the error Claude Code gives when it refuses to publish or read an artifact because the session has no claude.ai login it can use for artifacts. One variant says that this remote session authenticates through the machine that launched it. For that variant, sign in to claude.ai on the launching machine, then reconnect the session.